In Anthropic's AI-native SDLC playbook, a stage of the software development lifecycle (SDLC) ends by committing an artifact, and that commit initiates the next stage. An accepted intent.md triggers the requirements and design pass. An approved spec.md triggers plan mode. A merged PR triggers the pipeline. A breached control band in production writes the next intent.md, and so the loop continues.